A log-analysis daemon for a network operations center, written in Go, stops compiling where it fills in beta names for a Claude model listing. The engineer switches the call to the beta service, keeps the old params struct, and the build still fails.

In the Go SDK for Claude API version `2026-10-21`, neither `ModelGetParams` nor `ModelListParams` has a `Betas` field. Sending a beta header with a model listing takes two edits together: the service becomes `client.Beta.Models`, and the params type becomes `anthropic.BetaModelListParams`.

```go
// Before
page, err := client.Models.List(ctx, anthropic.ModelListParams{
	Betas: []anthropic.AnthropicBeta{beta},
})

// After
page, err := client.Beta.Models.List(ctx, anthropic.BetaModelListParams{
	Betas: []anthropic.AnthropicBeta{beta},
})
```

The beta service returns `BetaModelInfo` where the non-beta one returns `ModelInfo`, so the daemon's functions that receive the models need the new type as well.